Jamal, a sales operations specialist, posted a question in a busy Slack channel that Claude is in and assumed that Claude would answer. He's now unsure whether it will pick up his message, and he's looking for a separate app or web page where he can submit the request properly.

No other place is needed. Claude Tag, available on Team and Enterprise plans, works in Slack: people write to it in a channel, a thread, or a direct message, and it replies in that same place. To guarantee that Claude picks up a channel message, Jamal includes the mention:

```
@Claude assemble the current state of the renewal project.
```

The `@Claude` mention is what makes pickup certain in a channel. Claude then answers there, where his teammates can read the exchange.